The Plugins API, including its Get Plugin Version endpoint (`GET /v1/organizations/plugins/{plugin_id}/versions/{version}`), is available to Claude Enterprise organizations only. Two groups are explicitly excluded. Claude Platform organizations, also called Claude Console organizations, do not have access. Organizations with HIPAA readiness enabled do not have access either, so being on Claude Enterprise is necessary but not enough on its own.